**Q:** I see `x-should-retry: false` on a 5xx response, and the Anthropic Go SDK gave up right away. Aren't 5xx errors always retried?

**A:** Not always. For most methods, such as `client.Messages.New()`, 5xx server errors are among the failures that the SDK retries by default, but an `x-should-retry` response header takes priority. When the header is present, with a value of `true` or `false`, the Go SDK follows it instead of the HTTP status. That explains why your call returned without another attempt.

Some create methods, such as `client.Beta.Agents.New()`, follow narrower rules. They retry only on 429 Too Many Requests or when the SDK can't connect, and they return any other error without a retry even if the response has `x-should-retry: true`.